Kwame's inventory script at a university research computing group reports fewer workspaces for a service account than his colleagues expect. It makes a single request and stops, and he is unsure how to ask for the rest or how to tell when he has everything.

The beta Claude API endpoint List Workspaces For Service Account paginates with a cursor. Each response carries `next_page`, an opaque string that Kwame passes back unchanged as the `page` query parameter of the next request:

```
GET /v1/organizations/service_accounts/{service_account_id}/workspaces?page={next_page}
```

His loop ends when `next_page` is null, which means there are no more results. A cursor that no longer matches an active membership returns a 400 invalid-request error, and he recovers by starting over from the first page. Every request needs an `org:admin` OAuth access token; Admin API keys are not accepted.